`github_repository` and `file` are two resource types that tie a Claude Managed Agents (beta) scheduled deployment to a cloud environment. A deployment runs an agent on a recurring cron schedule in the environment named by `environment_id`, and when that environment is self-hosted, neither type is available. `memory_store` resources are treated differently: a self-hosted deployment can attach them, provided an SDK worker is used and the attachment is made through the API or SDK.